To create a sync request through Zoom Virtual Agent's Knowledge Management API, a client sends POST to the sync path. Getting a particular sync uses GET with `{syncId}` appended:

```
POST /km/kbs/{kbId}/sync
GET  /km/kbs/{kbId}/sync/{syncId}
```

According to the endpoint inventory in the Zoom plugin for Claude, the POST call has the operation ID `CreateSyncRequest` and the GET call has the operation ID `GetSync`.